# Glossary: six terms for async tools on the Claude Messages API

Async tools let an application reply to a slow custom tool call at once and deliver the outcome later. They work on Claude Opus 4.8 and newer models, such as `claude-sonnet-5-6`, and need no beta header of their own. Batch processing doesn't support them.

**Running result.** A `tool_result` block with `"status": "running"`. When it is the first result of a call, that call becomes async. If Claude's response made other calls too, their results travel in the same message, as they always do. The tool's definition stays unchanged.

**`running`.** The `status` value for a call that is still in progress. It is the only value that leaves the call open to further results.

**`completed`.** The `status` value for a call that has ended. A block that carries neither `status` nor `is_error` has the same meaning, so an ordinary result already counts as completed.

**`failed`.** The `status` value for a call that has ended with an error. It is equivalent to `is_error: true`, and its `content` must be non-empty text. One block can't carry both `status` and `is_error`, even when `is_error` is `false`.

**Late result.** A further `tool_result` block for a call whose first result was a running result. The work's output belongs here.

**Wait tool.** The tool of type `wait_20261101`, named `wait`, which the application declares in `tools` and answers itself. A supported model calls it when a result is outstanding and it has nothing more to do or say. Without the tool, the model's only options would be to check on the work repeatedly or to end its turn with nothing to say. When it does have a report or an answer for the user, it can deliver that and end its turn.